**Q: Mac fleet on Jamf. What domain does the Claude Code profile target, and how do I translate the JSON?**

Deliver the macOS configuration profile to the `com.anthropic.claudecode` managed preferences domain. Keep the same top-level keys you would use in `managed-settings.json`, write nested settings as dictionaries, and write lists as plist arrays.

Take this policy as an example:

```json
{
  "permissions": {
    "deny": [
      "Read(./.env)",
      "Read(./secrets/**)"
    ]
  },
  "allowManagedPermissionRulesOnly": true
}
```

In the profile, `permissions` and `allowManagedPermissionRulesOnly` remain top-level keys. `permissions` becomes a dictionary, and `deny` inside it becomes a plist array holding the two rules. Claude Code reads the profile at startup and checks it for changes every 30 minutes.